By default, a Claude Code skill stored in a directory under `.claude/skills/` or `~/.claude/skills/` is invoked by that directory's name, so `.claude/skills/deploy-staging/SKILL.md` answers to `/deploy-staging`. You can get a shorter command such as `/deploy` into the `/` menu without renaming the folder, and the folder name remains a valid way to run the skill. The one condition is that no other command has taken the name. The setting for this is the `name` field in the `SKILL.md` frontmatter, here `name: deploy`.